The same request, with the same key, works from a furniture maker's laptop and is refused with `403` when the developer has it run inside a Claude sandbox. She is about to ask for a more powerful key.

Before that, she should look for `error.details.error_code` in the response from the Claude Tag API, a beta for Claude Enterprise organizations. When a `403` has a code, the trouble is the kind of key, its scopes, or a change that the organization can't make. `organization_level_scoped_api_key_required` and `api_key_scope_missing` are two such codes.

Her response has none. One cause of a codeless `403` is a request sent from a Claude sandbox with restricted network access, and the remedy is to send it from outside the sandbox. The other cause to check concerns Bundle requests in organizations that use a customer-managed encryption key.